Which JWTs from a trusted identity provider may obtain a Claude Platform token, and as whom does that token act? Workload Identity Federation (WIF) answers both questions in one resource. Its `match` conditions decide which JWTs from the registered issuer (`fdis_...`) qualify, and its `target` gives the service account (`svac_...`) whose identity the resulting tokens take on. That resource is the federation rule, identified by an ID that starts with `fdrl_`, and the Admin API can create and manage it.